**How to send a first Claude request from C#**

The official Anthropic SDK for C# reaches a .NET project through one command, run in the project folder:

```bash
dotnet add package Anthropic
```

Two namespaces cover a basic call. `Anthropic` holds `AnthropicClient`, the object that talks to the Claude API. `Anthropic.Models.Messages` holds the request and response types, among them `MessageCreateParams`, `UserMessageParam` and `TextBlock`.

```csharp
using System;
using System.Linq;
using Anthropic;
using Anthropic.Models.Messages;

AnthropicClient client = new();

var response = await client.Messages.Create(new MessageCreateParams
{
    Model = "claude-opus-5-6",
    MaxTokens = 16000,
    Messages = [new UserMessageParam { Content = "What is the capital of France?" }]
});

foreach (var text in response.Content.Select(b => b.Value).OfType<TextBlock>())
{
    Console.WriteLine(text.Text);
}
```

No key appears in this program. A client built with the plain `new()` finds its credentials in the environment, where it can use the `ANTHROPIC_API_KEY` variable, the `ANTHROPIC_AUTH_TOKEN` variable, or a profile created by `ant auth login`. For work on your own machine, prefer this form to writing a key into the code.

The request sets three fields: the model ID, the `MaxTokens` limit and the list of messages. `client.Messages.Create` is asynchronous, so the program awaits it.

The loop at the end needs a short explanation. Each item in `response.Content` is a `ContentBlock`, a union wrapper that holds one of several block kinds. Its `.Value` property returns the object inside the wrapper, and `OfType<TextBlock>()` then keeps only the text blocks. Replacing that filter with `OfType<ThinkingBlock>()` selects the blocks that carry Claude's thinking instead.